**Matching company logins to accounts that already exist**

A design agency used Yuki's file-sharing product for years before moving its AI tools to corporate login. Now longtime users connecting through those tools land in empty new accounts instead of their old ones.

Yuki's token service is a Model Context Protocol (MCP) Authorization Server, and the MCP Enterprise-Managed Authorization extension addresses this through account linking. The ID-JAG (Identity Assertion JWT Authorization Grant) issued by the enterprise identity provider always contains a subject claim. It may also contain an email claim, which can link the enterprise identity to an existing account.

Yuki uses the subject claim as the primary stable identifier for each user. She falls back to the email claim to match pre-existing accounts that were created before enterprise-managed authorization was configured. Because the email claim is not guaranteed, her code cannot depend on it being there.